**Three reference pages under `about-claude/`**

The URL prefix platform.claude.com/docs/en/about-claude/ contains three general Claude Platform reference pages:

- Pricing (`pricing`) gives the full price list, batch discounts and prompt caching rates included.
- "Model IDs and versioning" (`models/model-ids-and-versions`) explains how IDs, aliases and pinned snapshots work.
- "Model deprecations" (`model-deprecations`) lists lifecycle status and retirement commitments for every Claude model.

None of the three is tied to a single model version such as Claude Opus 5.5.